**Q: I heard "Building with the Claude API" on Claude Academy is just lessons with one test at the very end. True? And do I get anything for finishing?**

There is more testing than that. The Claude Academy course "Building with the Claude API" has 8 quizzes in total. Seven of them close individual sections: accessing Claude with the API, prompt evaluation, prompt engineering techniques, tool use with Claude, features of Claude, Model Context Protocol, and agents and workflows. The eighth and last quiz is the Final Assessment, which has its own section at the end of the course. As for finishing, the course outline lists a completion badge after the Final Assessment.